An older API account gets no exemption when it calls Claude Mythos 5.2 or Claude Fable 5.2. If its integration rewrites an earlier message, swaps the tools, or edits the system prompt ahead of a thinking block (Claude's encrypted reasoning from a previous turn) and then sends that block back, the Messages API responds with an error unless the developer has opted in to dropping the affected blocks. The rule behind this behavior is called preserved thinking, and on these two models it holds for every account, whenever it was created.